A developer writing a command-line tool wants to handle failures precisely in some places and lump them together in others. She asks how a function's signature can tell her what might go wrong.

In the Anthropic Rust SDK (anthropics/anthropic-sdk-rust), CLAUDE.md has each function return the narrowest error that it can fail with, without variants that it cannot return. The type follows from what the function does:

- `CallError` if it sends a request
- `StreamError` or `BodyError` if it reads a response
- `ParseJsonError` if it only parses

Where she wants precision, she works with the narrow type and meets only cases that can occur. Where she wants one type for everything, she converts, because all of these errors convert into `anthropic::Error`.